Not every obstacle in a Claude API eval is a defect, since some are put there deliberately. The ones to fix are accidental: a dependency that is absent, a fixture that was not provided, a service that cannot be reached. If a missing package makes all variants fail the same case, that score reflects the setup, not the system being compared. The harness check that catches this asks whether the environment is complete and functional.